# Worked example: reading one `github_access` entry

A `ccr_agent_proxy_profile_created` activity from the Compliance API (`GET /v1/compliance/activities`) records a new Claude Code agent proxy profile, a reusable bundle of access policy. Its `github_access` entries describe GitHub repository access. Suppose one entry has these illustrative values:

| Field | Value |
|---|---|
| `access_mode` | "list" |
| `ghe_configuration_id` | 7 |
| `repos`, `repo_ids` | 100 entries each |
| `repos_truncated` | true |
| `repo_count` | 140 |
| `read_only_repo_ids` | 3 entries |
| `read_only_repo_count` | 3 |

**How is access granted?** "list" means exactly the repositories in `repos`, plus those in `read_only_repo_ids` for reading only. The other values are "none", for no access, and "all", a legacy value that predates required per-repository grants and can no longer be assigned.

**Which host?** `ghe_configuration_id` is absent for github.com installations, so its presence shows that this is not one. The field names the installation's GitHub host configuration and separates installations that have the same numeric ID across github.com and GitHub Enterprise Server hosts.

**How many repositories are writable?** The answer is 140. Both `repos` and `repo_ids` are capped at 100 entries, `repos_truncated` confirms that some were omitted, and `repo_count` includes the omitted ones. Forty repositories are granted without being named in this entry.

**How many are readable?** Read-only repositories are outside `repos`, `repo_ids` and `repo_count`, so they add to the total: 140 + 3 = 143. `read_only_repo_ids` has its own cap of 100 IDs, and here its length equals `read_only_repo_count`, so it is complete. With no read-only repositories, `read_only_repo_count` would not be included.